**My manager asked why we'd automate the repo settings on a Claude Tag Bundle at all. What's the payoff, and where does the access take effect?**

The payoff is that Claude can work with each team's code from Slack, while your own systems control which repositories are involved. A Claude Tag Bundle can give Claude access to GitHub repositories, and that access applies wherever you attach the Bundle in Slack. Changing the Bundle's repositories therefore changes what it grants in the places where it is attached.

As an example, one Bundle might let Claude write to your app's repository and only read your documentation's. The automation goes through the Claude Tag API, a beta (header `experimental-claude-tag-2026-10-21`) that only Claude Enterprise organizations can use.